A sales enablement trainer had given her reps a helper that assembles customer briefs on request, yet half of them walked into meetings without having run it. Travis Bryant, Head of US Mid-Market GTM at Anthropic, identifies the cause in his own Claude Cowork setup. His call-prep skill gathers spend from BigQuery and pipeline status from Salesforce into a brief, but he says the scheduler that triggers it mattered more: "The scheduler was the bigger unlock than the skill itself." His reason is memory. As long as prep is a slash command, he has to remember to type it. Once prep starts running on its own, he stops forgetting it. In his setup the skill runs before each meeting, and the brief is already there when he opens his laptop.